Answering customer email until 9 or 10 p.m. every night was the routine of one Anthropic account executive before he built tools to help. The late hours came from a book that had grown to 600 or 700 accounts, on top of 10 to 15 customer calls each day. That account executive was Jared Sires, whose workload Anthropic described in the June 5, 2026 article "How one Anthropic seller rebuilt his team's workflows with Claude Code."